**Reaching Cloud Storage without handing over a key**

Priya runs analytics for a retailer and wants Claude, working in her team's Slack channel, to read sales files from a Google Cloud bucket. Her first idea is to generate a long-lived key file and paste it somewhere Claude can use it.

A Google Cloud identity connection in Claude Tag avoids the key altogether. It uses workload identity federation: Claude exchanges a short-lived identity token at a workload identity pool that Priya's organization creates, then calls Google Cloud APIs with the result. No service account key is stored in Claude.

The token names her organization and the agent making the request, meaning Claude's identity in one Slack channel. The pool's attribute condition decides which tokens to accept, so the rule about who gets in lives in her own Google Cloud configuration.